Claude has no way to swap its identity token for an access token from inside its own sandbox when it uses a Claude Tag authorization server connection. Asking it to run the OAuth 2.0 exchange against your token endpoint by hand won't work, because that step takes place somewhere else. Claude makes requests to the API hosts you allowed, and the bearer token is added to them on its behalf. The component that does the exchange, outside the sandbox, is Agent Proxy.